**Q: Can Claude Desktop export its own configuration for the Enterprise Admin Console? And if I use the redacted option, is the file safe to pass around as is?**

Yes to the export. Open the in-app configuration window. On the workstation where you built the configuration, choose **Export > JSON config**. On a device configured by an MDM profile or registry policy, choose **Export > JSON config (redacted)**, which needs Claude Desktop 4.23118.0 or later.

Don't treat "redacted" as fully clean. It masks the values of API key, token, and header settings. URLs, arguments, and text fields can still contain other secrets, so read through those before you upload or share the file.